A hand-written script copies HashiCorp Vault tokens into the cluster where an esports league runs its match-recap agents. The self-hosted Claude Managed Agents server is deployed on Kubernetes, and the developer would rather have it prove who it is with the identity the cluster already gives it.

With `secret_store.type: hashicorp_vault`, the `kubernetes` login method does that. It requires `secret_store.kubernetes.role`, the Vault role that the server logs in as. Bind that role to the server's service account.

```yaml
secret_store:
  type: hashicorp_vault
  prefix: recap-agents/
  address: https://vault.example.com
  kubernetes:
    role: cma-server
```

Two more settings have defaults. `secret_store.kubernetes.mount_path`, where Vault mounts the Kubernetes login method, is `kubernetes`. `secret_store.kubernetes.service_account_token_file`, the path of the token that the server presents at each login, is `/var/run/secrets/kubernetes.io/serviceaccount/token`. Exactly one login method is allowed, so remove any `token_file` or `approle` setting. On Kubernetes, these settings go in the server Helm chart's `server.config` value.